**Why Claude Code warns before changing models partway through a conversation**

After a mid-conversation model change, the following response has to re-read the entire history with none of it cached. Because of that, Claude Code 2.1.108, released on April 14, 2026, began alerting users ahead of the switch. The warning appeared in the `/model` command when it was used during an ongoing conversation.